**Why the Python session entrypoint wraps its work in a task**

A signal handler needs something to cancel, so the Python entrypoint of a per-session Claude Managed Agents (beta) container in a self-hosted environment puts its work in an asyncio task. `task.cancel` is registered for both stop signals, and `contextlib.suppress` absorbs the cancellation while the task is awaited. Authentication comes from the per-session work secret, which leaves `AsyncAnthropic()` without arguments. The coroutine inside the task is `EnvironmentWorker.handle_item()`.

```python
import asyncio, contextlib, signal
from anthropic import AsyncAnthropic
from anthropic.lib.environments import EnvironmentWorker


async def main() -> None:
    async with AsyncAnthropic() as client:
        worker = EnvironmentWorker(client, workdir="/workspace")
        task = asyncio.create_task(worker.handle_item())
        for signum in (signal.SIGINT, signal.SIGTERM):
            asyncio.get_running_loop().add_signal_handler(signum, task.cancel)
        with contextlib.suppress(asyncio.CancelledError):
            await task


asyncio.run(main())
```